**Q: Did Claude Fable 5 actually change the size of the jobs Rakuten hands to an agent, or were they still slicing everything into small pieces?**

It changed the size, according to Yusuke Kaji, Rakuten's General Manager of AI for Business. "Before Fable, we had to break work into well-defined chunks for the agent to execute," he said in Anthropic's July 2026 article. With Claude Fable 5, he could hand over a whole task and run several at once. Because Fable 5 self-corrected mid-run, sign-off became feasible for the first time, and the unit of work Kaji delegated shifted from the task to the decision.